A user asks Claude for a monthly report from Jonas's analytics connector. His tool returns a download target, the URL from which Claude fetches the file, yet the report never arrives. With file transfers (an experimental MCP extension), the storage log decides the next step.

If storage received no `GET`, Jonas checks the URL's host against the file transfer requirements and confirms that Claude Code isn't in plan mode. He also compares the target with the rules for targets, and an `include` target with its own rules.

If storage received the `GET` and the download failed, he compares the status, size, digest, and `ETag` that storage sends with what Claude expects. A whole file needs status `200`. A `Range` request needs `206`, or `200` with the whole file. A redirect or any other status fails the download.